# Decision guide: who gets a Claude Platform user profile, and of which type

User profiles let Anthropic attribute Claude API traffic to the individual end customers you serve. For each candidate, ask these questions in order.

**Is the traffic your own?** Then skip it, because your own usage doesn't need a user profile. User profiles are created in the organization that handles end-customer traffic. If you are unsure whether your own usage belongs in an organization of its own, ask your account team or, without one, Anthropic support.

**Is the candidate a workspace?** Don't create a user profile for it. The owner of a user profile is the organization as a whole, and its ID is valid on requests through any of the organization's workspaces. A customer whose requests run through two workspaces still uses one ID. One exception exists: a workspace that has a different user profile attached to it. That attachment can't be replaced or removed.

**Is the candidate one person at a customer company?** The company is the end customer, so the company gets the single user profile. Send the company's ID on requests for everyone who works there.

**Is it an end customer?** Create one user profile and choose `access_type` by the relationship:

| Relationship | `access_type` | Must you send it? |
| --- | --- | --- |
| The customer uses your product | `application` | No, it is set when the field is left out |
| The customer is a company buying API access from you, for example through your gateway | `passthrough` | Yes |

A request that omits `access_type` for a gateway customer therefore produces an `application` user profile, which is the wrong type for that customer.